How leads from an instant form reach the customer relationship management system (CRM), and how quickly, is one thing to review in a Meta lead ad setup. Cost per lead by ad and form is another, as is form type and questions measured against lead quality. Reviewing and building these lead ads is handled by `meta-lead-ads`, a skill in the Meta Ads Skills by PaidSync.ai plugin on the Claude marketplace.